If all events from `$client->messages->createStream()` show up together at the end of a Claude response, the HTTP client under the Anthropic PHP SDK is buffering the body. Incremental delivery only works when the client hands the body over piece by piece. There are two fixes. A developer can install Guzzle, or can provide a PSR-18 client (the HTTP standard the SDK uses) that is able to stream, passing it through the `streamingTransporter` request option.